The page titled "Model IDs and versioning" sits at https://platform.claude.com/docs/en/about-claude/models/model-ids-and-versions in the Claude Platform documentation. Three topics make up its scope: model IDs, aliases, and pinned snapshots, with an explanation of how each works. A model ID is the string that identifies a model on a given platform, and it can vary between platforms. For example, Claude Fable 5 is `claude-fable-5` on Microsoft Foundry and `global.anthropic.claude-fable-5` on Amazon Bedrock (bedrock-runtime).